**Q: A loss of 15.0 shows as -$15.0 in a datapack-builder file, right?**

No. Negatives go in parentheses, so the figure reads $(15.0) rather than -$15.0. That convention comes from the final delivery checklist of the datapack-builder skill, part of the investment-banking plugin in Anthropic's financial-services GitHub repository. The checklist's items on years and numbers set four more conventions for the Excel data pack:

- Years display without commas: 2020, 2021, 2022
- Financial data has $ signs: $50.0, $125.5
- Operational metrics have no $ signs: 100 stores, 250 employees
- Percentages display as 15.0% or 25.5%